**Q: I tagged `@claude` on an outside contributor's pull request in the Claude Code Action repo and got no response. Why not, and what if I copy their commits onto a branch in the main repo?**

Mentioning `@claude` on a pull request from a fork does nothing in the anthropics/claude-code-action repository. The workflow file `claude.yml` skips its Claude job for such pull requests, so the silence is expected.

The repository's contributing guide warns maintainers against the workaround you describe. Don't push the fork's commits to a branch in the repository, because Claude then trusts those commits as yours, although an outside contributor wrote them. For more on this, the guide points to a reference titled "Running code from pull requests".